Once a Java client has made up its mind about a tool call that a Claude Managed Agents session paused, it reports the verdict as an event on that session, using the same beta `send` method that delivers user messages. The event names the call by the tool-use event's `call.id()` and carries allow or deny. A small helper turns an ID and a boolean into a `BetaManagedAgentsUserToolConfirmationEventParams` in the Anthropic Java SDK:

```java
BiConsumer<String, Boolean> confirm = (toolUseId, allow) ->
    client.beta().sessions().events().send(session.id(), EventSendParams.builder()
        .addEvent(BetaManagedAgentsUserToolConfirmationEventParams.builder()
            .toolUseId(toolUseId)
            .result(allow
                ? BetaManagedAgentsUserToolConfirmationEventParams.Result.ALLOW
                : BetaManagedAgentsUserToolConfirmationEventParams.Result.DENY)
            .build())
        .build());
```